A folder of numbered shell scripts sets up the Claude resources for a car-wash chain's customer-help agent. Colleagues run them by hand, while the rest of the company's infrastructure changes only through reviewed Terraform plans. The team lead wants one process for everything.

The Anthropic Terraform provider fits this need. It manages Claude Platform resources as code, so a change to them is reviewed, planned and applied the same way as a change to any other infrastructure.

One condition affects how the team adopts it: the provider is in beta, and its resource types and their arguments can change during that period. Committing the Terraform lock file to the repository lets the team choose when to take on those changes. The provider needs Terraform 1.11 or later and the `ant` CLI.